Later runs of the setup component on Argo CD can leave the live pods of a Claude Enterprise MCP tunnel with a certificate that the tunnel doesn't trust. For installs that use the **Your own CA** option, the safeguard is a change to the chart values followed by one more sync: after the first sync, set `setup.skip: true`. The deployment counts as finished once that second sync has run and the pods show Ready.